**A member shared his personal plugin with more people this morning, but its last-modified time is unchanged. What does that timestamp actually track?**

Shares are outside it. In the Claude Enterprise Plugins API, `updated_at` stays put for changes to shares, to installation settings, and to `content_scan` alone.

It moves when the served version (the one members get) changes and when the plugin becomes pinned, which is the point at which `served_version_pinned` goes from `false` to `true` and stays there. Storing a new version normally moves it too. The exception is a waiting version, which moves `updated_at` when it becomes the served version and not necessarily when it is stored.

To see who the plugin is shared with, read `GET /v1/organizations/plugins/{plugin_id}/shares`.